**Q: I'm new to building on the Claude API. I heard something changed about what comes back when Claude says no to a request. What's different?**

A refusal now comes with a reason attached. Anthropic's Claude changelog entry "Refusal responses now say why" states that a refusal response from the Claude API returns two things: a category and an explanation. The stated purpose is routing, meaning that your app can read which kind of refusal it received and handle each kind in its own way. Both pieces arrive in the `stop_details` field on the response. The changelog files the change under the Safeguards feature and lists it for API accounts.